`text_editor_code_execution_tool_result_error` is the error form of the `content` in a `text_editor_code_execution_tool_result` block of the Claude Messages API. Its `error_code` is one of `invalid_tool_input`, `unavailable`, `too_many_requests`, `execution_time_exceeded` or `file_not_found`. The object can also include `error_message`, an optional field whose value is a string or null.

```json
{
  "type": "text_editor_code_execution_tool_result_error",
  "error_code": "file_not_found",
  "error_message": null
}
```